A knitting-pattern marketplace has an agent resize patterns into new files. Lacking a way to reach them, the developer tells the agent to paste each file's full contents into its final reply, then cuts the text apart with string matching. Patterns containing unusual symbols break the parser.

Claude Managed Agents has a set place for such results. A session is one run of the hosted agent, and its artifacts land in `/mnt/session/outputs/`. Application code lists them by scoping a file listing to that session, passing the session's ID as `scope_id`:

```
files.list({scope_id: session.id, ...})
```

The `...` stands for the call's other arguments. The developer removes the paste-everything instruction from the prompt, lets the resized patterns land in `/mnt/session/outputs/`, and builds the seller's results page from this listing instead of from parsed reply text.